**We have `remote.defaultEnvironmentId` set in Claude Code. Do I need to clear it before dispatching to our test environment? I assumed the setting wins.**

Leave the setting alone. The `--environment` flag takes precedence over `remote.defaultEnvironmentId`, so the session is created on whichever environment ID you pass on the command line:

```bash
claude -p "<prompt>" --environment <environment-id> --output-format json
```

A CI script can therefore target a test environment explicitly, even on a machine whose settings name a different default. Make sure that machine runs Claude Code v2.1.224 or later, which the flag needs. Self-hosted environments, which run Claude Code cloud sessions on a runner image you build and maintain, are a public beta for Team and Enterprise plans.